# Troubleshooting Claude message threads: rejected and missing threads

Message threads are a beta feature of the Messages API. A `/v1/messages` request with a `thread` parameter either creates a server-held conversation or continues one from a previous response `id`.

## First checks

Confirm the platform. Threads work in beta on the Claude API, Claude Platform on AWS, Claude Models on Google Cloud (Anthropic managed), and Microsoft Foundry. Then confirm that the request sends the required beta header, spelled exactly `message-threads-2026-08-12`.

## 404 with `thread_not_found`

This error means the API can't continue the thread. Threads are temporary: their contents are removed at most 1 hour after the last use, so an agent that resumes after a two-hour pause has no thread left to continue. Send the full conversation, including the new messages, in a new request with `"thread": {"type": "create"}`, along with `system` and `tools`.

## 400 with `thread_unsupported_request` and `hipaa`

When `error.details.unsupported` holds `hipaa`, the organization has HIPAA readiness enabled. Message threads are not HIPAA eligible and don't support such organizations. The cause is an organization setting, so editing the messages will not clear it. Send the full conversation without `thread`.

## 400 from token counting, or an error in batch results

The endpoint that threads apply to is `/v1/messages`. A token counting request that includes `thread` returns a 400 error, so count the full conversation with `system` and `tools` instead. A Message Batches item that includes `thread` ends with an `invalid_request_error` in the batch results.